The tres-cost-basis skill of the TRES Finance plugin for Claude Code does not stop once a cost basis calculation has been triggered. It instructs Claude to poll the calculation status about every 10 seconds until `status = "DONE"`. At that point Claude proceeds automatically to show the results per asset and the financial issues.